A developer at a bike-rental startup sends Claude login parameters from her server first, then forwards the rider's browser to Claude. Her handler redirects no matter what came back, and she wonders what it ought to do when that first call fails.

In Sign in with Claude (beta), the first call is a pushed authorization request, which exchanges the authorization values for a short-lived `request_uri`. If it returns an error, do not redirect the browser. In Python with `httpx`, check the status before reading the body:

```python
response = httpx.post("https://auth.claude.com/v1/oauth/par", json=values)
response.raise_for_status()  # on an error, do not redirect the browser
request_uri = response.json()["request_uri"]
```

Here `values` is the dictionary of request fields, such as `client_id`, `state` and `code_challenge`. Because `raise_for_status()` runs first, a failed request stops the handler before it builds the redirect URL.